Every morning Sofia pastes her library's coding conventions into the chat by hand. The conventions already sit in the library's `CLAUDE.md`, and she attaches the library folder when she works on her app, but Claude Code acts as if the file were absent.

Instruction files in an `--add-dir` directory are opt-in. Claude Code loads `CLAUDE.md` files, `.claude/rules/` and `CLAUDE.local.md` from such a directory only when `CLAUDE_CODE_ADDITIONAL_DIRECTORIES_CLAUDE_MD=1` is set:

```bash
CLAUDE_CODE_ADDITIONAL_DIRECTORIES_CLAUDE_MD=1 claude --add-dir ../ui-library
```

Started this way, Sofia's session picks up the library's `CLAUDE.md` and its rules folder, and the pasting can stop. `CLAUDE.local.md` carries a second condition: the `local` setting source has to be active as well. That source is enabled by default, so the condition matters only if she has excluded it.